**Commercial Counsel plugin: connect a research tool first**

The Commercial Counsel plugin (`commercial-legal`) in Anthropic's claude-for-legal GitHub repository comes with a setup recommendation in its README: connect a research tool, such as CourtListener, before anything else, because the plugin's citation guardrails depend on it. With no research tool connected, each citation is tagged `[verify]`, and the reviewer note that sits above each deliverable records that sources weren't verified. The skills still run in that state. What a research tool changes is who does the checking, since it shifts verification work off the user.